**Q: After my tool runs, can I send Claude just the result? Resending earlier messages on Bedrock feels redundant.**

The result by itself isn't enough. Tool use with Claude on Amazon Bedrock depends on keeping the complete message history, so your follow-up request carries the whole conversation. For a single tool call, that means three messages in order:

1. The original user message, such as "What time is it?"
2. The assistant message, including both its text part and its `toolUse` part (the structured request naming the tool and arguments).
3. A user message containing the ToolResult part with your tool's output.

Notice that the ToolResult goes in a message with the user role, and that the assistant message is sent with its `toolUse` part included, not trimmed down to its text.